**Listing a parent organization's IdP connections**

For each identity provider connection, the Compliance API can report its identifier (`id`), whether directory sync is on (`directory_sync_enabled`), whether single sign-on is on (`sso_enabled`), plus the flags `shown_at_sign_in` and `sso_restricted_to_scim_directory_members`. These records arrive with the oldest connection first, in the effective organization settings response from GET `/v1/compliance/organizations/{organization_id}/settings`, under the setting name `identity_providers`. The connections belong to the parent organization, so sibling organizations show identical data. An API key restricted to one organization does not receive the setting.